**Handling `error=access_denied` in order**

`error=access_denied` reaches the app's redirect URI, together with the app's `state` value, when a Claude Platform OAuth linked billing (beta) attempt ends unapproved. Work through it in this order:

1. Check the two causes the developer can fix: the app's **Who can link** setting, and a person missing from **Test users** on an app that isn't live.
2. Tell the person linking didn't complete, without assuming they declined.
3. Ask which Claude account they signed in with and what role they hold in the organization they want to link.
4. For another try, create a new pushed authorization request and send them to approve.